**Q: I'm pretty new to this. We're kicking off a deal next week and I'll have a pile of related files. Can the GC AI plugin for Claude keep them together so my questions only look at that deal?**

That is the job of `organize-matter`, one of the components of the GC AI plugin for Claude. It groups documents into a GC AI project, also called a matter, so that later review and questions are scoped to it. The plugin's Claude marketplace listing says to use it when you are starting a new matter, deal or case, or when you want a set of files kept and worked on together. Your new deal matches the first situation directly.